A revised price list cannot overwrite the version already stored for your Claude requests. You upload the revision as a new file and then delete the earlier one, because uploaded files accept neither edits nor new names. Size matters along the way: a single file may be at most 500 MB, and everything an organization stores must fit within 1 TB. These are the storage limits and lifecycle rules of the Claude Files API.